**`tags`, `display_color` and timestamps in Get Workspace**

`tags`, `display_color`, `created_at` and `archived_at` are fields in the example response of Get Workspace, the beta Claude API endpoint that retrieves one Workspace. `tags` is an object of string key-value pairs, `display_color` is a hex color code, and the other two are timestamps:

```json
{
  "archived_at": "2024-11-01T23:59:27.427722Z",
  "created_at": "2024-10-30T23:58:27.427722Z",
  "display_color": "#6C5BB9",
  "tags": {
    "env": "prod",
    "team": "platform"
  }
}
```